Four intervals locate delays late in the software development lifecycle. CI history gives the time between a CI trigger and the final result, with queue time and reruns counted. PR (pull request) history gives the time from ready for review until required approvals are complete. Combined with deployment logs, it also shows merge to live in production. The incident tracker and deployment logs show how long a detected problem takes to have its fix live in production. Anthropic's article "The path to an AI-native SDLC" labels these Deploy: CI, Deploy: review, Deploy: release, and Maintain.